**One of my tool descriptions says "database query" and another says "query the database". Can a single regex search in the Claude API catch both?**

Yes, alternation handles it. With the regex tool search variant (`tool_search_tool_regex_20251119`, on Claude 4.5 and later models), Claude searches your tool catalog with Python `re.search()` patterns, and `"database.*query|query.*database"` matches the two words in either order.

Two other common shapes are worth knowing. A wildcard pattern such as `"get_.*_data"` picks up a family of similarly named tools, for example `get_user_data` and `get_weather_data`. A bare keyword such as `"weather"` matches tool names and descriptions that contain that word. Claude writes these patterns, matching ignores case, and each pattern is limited to 200 characters.